Extracting multiple ZIP files from a Claude export into one shared folder risks having the parts overwrite one another, so every ZIP belongs in a separate folder. Team and Enterprise Primary Owners can run into this when their organization data export is large, because in that case the artifact list may arrive divided among several ZIP files instead of a single one.